Each time his own skill generates a new React component, Marcus has to follow up and ask Claude to lint it. The check concerns only that one job, and he wants to stop asking.

An embedded verification check in Claude Code solves this. It fires automatically as part of the producing skill, the skill that creates the work, so the check belongs to one specific workflow and runs without being asked. The simplest version is a one-line append to the producing skill's body. Delba de Oliveira's July 22, 2026 article adds this to its `scaffold-component` example:

```
After creating the component file, run eslint on it and
address any errors before reporting completion.
```

Marcus confirms the embed by invoking the skill on a fresh task and seeing the new step run. Embedding works only on skills he can edit; built-in and plugin-managed skills should be chained instead.